**Limiting capabilities when exchanging the session token**

`CLAUDE_CODE_SESSION_ACCESS_TOKEN`, the signed JWT given to each session in a Claude Code self-hosted environment, can be exchanged by your service for internal credentials. Scope those credentials to what a single coding session should reach. Grant read and write access to the resources the session needs for coding tasks, and leave out administrative capabilities that the session's creator holds elsewhere. Self-hosted environments are in public beta on Team and Enterprise plans.